**400 error after moving to Claude API version `2026-10-21`**

*We switched API versions and our calls started failing with a 400. Our shared client always sends `temperature`, but we leave it at the default value, so surely that isn't the cause?*

That field is enough to trigger the error. API version `2026-10-21` removes three request parameters: `temperature`, `top_p` and `top_k`. Sending any of them on that version returns a 400 error, whichever Claude model you call. The distinction between default and non-default values belongs to earlier API versions, where Claude 4.7 and later models and Claude Mythos Preview reject non-default settings. Strip all three fields from the shared client, and use prompting to guide the model's behavior.